An independent developer who builds tools for investors wants to know what a large trading company intended for the year and whether outsiders had a place in it. In Anthropic's case study, etoro's plan for 2026 had four parts: rebuild its mobile app, launch a pro desktop platform for active traders, open an App Store to outside developers, and carry a new brand across the world. Two conditions applied to every piece. It had to work across trading, investing, wealth management, and neo-banking, and it had to hold up to regulators in multiple markets. Yoni Assia, etoro's founder and CEO, put the aim this way: "The ambition is not to build a trading app with AI added to it. It is to build an intelligent financial ecosystem where people can access the tools and capabilities they need in one place."